# Choosing where to look up Managed Agents usage

Usage from Claude Managed Agents sessions (beta) is visible in several places. Start from the question you need to answer.

**How much is the organization consuming overall?** Open the Usage page (`platform.claude.com/spending/api-usage`) or the Cost page (`platform.claude.com/spending/cost`) in the Claude Console. Session usage is included in the organization's totals on both pages.

**Which agent uses the most tokens?** For a quick look, set **Group by** to **Agent** on the Usage page.

**How can a script break usage down by agent or by session?** Call the Usage and Cost Analytics API. Grouping by `agent_id` gives a per-agent view, and grouping by `session_id` gives a per-session view.

**Which account is the usage reported under?** The usage report from the legacy Usage and Cost API includes session usage. The field to group by depends on how the session began:

| How the session was started | Group by | Value |
| --- | --- | --- |
| In the Console | `account_id` | ID of the member who started it |
| With a personal key scoped to a single workspace | `account_id` | ID of the member who started it |
| With a workspace key | `service_account_id` | ID of an Anthropic-managed service account (`svac_...`) |
| By a deployment | `service_account_id` | ID of an Anthropic-managed service account (`svac_...`) |

For the last two cases, `api_key_id` and `account_id` are both `null`, so those fields cannot attribute the usage.

**Who started one particular session?** Go to the Sessions page (`platform.claude.com/sessions`) in the Console and read the **Created by** column.